The exceptions to Claude prompt caching, the feature that stores prompt prefixes for reuse, are three kinds of blocks. Thinking blocks cannot be cached directly with `cache_control`, although they can be cached alongside other content when they appear in previous assistant turns. Sub-content blocks, of which citations are an example, also cannot be cached directly, so the top-level block is cached in their place. Empty text blocks cannot be cached at all. Most other request blocks are eligible.